**Q: How does Zoom's ERP chatbot sample post a report every morning without anyone asking?**

It uses the `node-cron` package to run a job on a schedule. In zoom-erp-chatbot-sample, as shown in the Zoom plugin's Team Chat samples reference, the expression `'0 9 * * *'` fires daily at 9 AM. The job fetches data with `getERPReport()` and calls `sendChatbotMessage` with a "Daily ERP Report" head, a `fields` block holding the report's fields, and an `actions` block containing a "View Details" button whose value is `view_report`.

```javascript
const cron = require('node-cron');

// Daily report at 9 AM
cron.schedule('0 9 * * *', async () => {
  const report = await getERPReport();
  
  await sendChatbotMessage(channelJid, accountId, {
    head: { "text": "Daily ERP Report" },
    body: [
      { "type": "fields", "items": report.fields },
      {
        "type": "actions",
        "items": [
          { "text": "View Details", "value": "view_report" }
        ]
      }
    ]
  });
});
```